**Claude Code usage stats in the Enterprise admin console: live, or delayed?**

The usage tab is updated daily, so it isn't a live feed. On July 2, 2026, Anthropic announced two new Claude Code tabs inside the Claude Enterprise admin console, one focused on usage and one focused on value. The usage tab shows active developers, session counts and top commands across the organization. An admin who wants to know how many developers are working with Claude Code, or which commands they run most, would look there. Estimates of what that activity is worth belong to the separate value tab.